`permissions.blockReadsOutsideWorkingDirectories` makes Claude Code's file tools refuse reads outside the working directories, in every permission mode. It can go in any settings file: user, project, local, or managed. Its companion, `permissions.blockReadsExemptPaths`, exempts folders or files from that block but has a narrower scope called host only. A host-only key takes effect solely through the `--settings` flag, the Agent SDK's `settings` option, or the SDK's `applyFlagSettings()` method.